# What a slow regulatory week looks like

An in-house lawyer at a regional bank checks for regulatory news every Monday before her team meeting. This week the report had almost nothing in it, and she wondered whether something had broken.

Nothing had. The reg-feed-watcher skill in the regulatory-legal plugin of Anthropic's claude-for-legal repository sorts items into tiers: always material, review-worthy and FYI, the lowest tier it reports. When a check turns up nothing above FYI, the skill tells Claude to report:

```
All quiet. [N] FYI items, nothing needing attention.
```

Here `[N]` is replaced by the count of FYI items found. A short report of this kind means the feeds were filtered and only low-priority items remained, so she has the count and the statement that nothing calls for action.